A Claude API request from Ruby can spend part of its timeout before it obtains a connection. This happens under heavy concurrency, when all pooled HTTP connections are in use and the new request has to queue for a free one. The Anthropic Ruby SDK charges that waiting period against the request timeout. The pool involved is the one that each `Anthropic::Client` instance keeps, which has a default size of 99.